A sales director had connected another tool to Claude and found that every question meant Claude reading through long, unprocessed call transcripts. He wanted to know whether any option handled this differently. Claap, which offers a plugin in the Claude marketplace, describes a different approach. Claap records calls, syncs emails and labels every customer signal into structured AI fields, meaning labelled data points drawn from those conversations. Its listing argues that most connectors hand Claude raw transcripts to wade through, while Claap hands it answers. The claimed result, in Claap's words, is that Claude "reasons over your full sales context instead of a slice of it." For the director, the practical difference is that the labelling happens inside Claap before Claude is asked anything.